The Plaud plugin for Claude, according to its listing in the Claude marketplace, supports five activities with a user's Plaud AI voice recordings. A user can browse the recording library, read transcripts, get AI summaries, extract action items and draft follow-up emails. The listing says that all of this happens "through natural conversation" with Claude.